A script passes `--limit` to an `ant` list command, expecting a short answer, and still receives the whole collection. The cause is auto-pagination: the Anthropic CLI fetches page after page from the Claude API, and `--limit` merely decides how large each server page is. For no more than N results overall, the flag to use is `--max-items N`, for example `--max-items 50` for a ceiling of fifty.